# Code Review: Listing a NuGet Package in the MCP Registry

A developer submits a change that lists an Azure DevOps MCP (Model Context Protocol) server in the MCP Registry, which is currently in preview. The server's `name` in `server.json` is `io.github.username/azure-devops-mcp`, and the server ships as a NuGet package.

Submitted entry in the `packages` array of `server.json`:

```json
{
  "registryType": "npm",
  "identifier": "Username.AzureDevOpsMcp",
  "version": "1.0.0",
  "transport": {
    "type": "stdio"
  }
}
```

Submitted README line:

```markdown
Listed as mcp-name: io.github.username/azure-devops-mcp.
```

**Comment 1: wrong package type.** The `registryType` field names the package type: `"npm"` for npm, `"pypi"` for PyPI, `"nuget"` for NuGet and `"cargo"` for Cargo (Rust). This package is NuGet, so change the value to `"nuget"`. The identifier `Username.AzureDevOpsMcp` can stay.

**Comment 2: confirm the host.** The MCP Registry currently supports NuGet packages only from the official NuGet registry, `https://api.nuget.org/v3/index.json`.

**Comment 3: the period breaks the match.** NuGet ownership is verified by finding an `mcp-name: $SERVER_NAME` string in the package README, where `$SERVER_NAME` MUST match the server name from `server.json`. The name here is right, but the period sits directly against it. In NuGet and PyPI READMEs the token has to be followed by a newline, whitespace, an HTML tag or `-->`. Move it to its own line or into a comment, which NuGet verification accepts:

```markdown
# Azure DevOps MCP Server

This MCP server manages Azure DevOps work items and pipelines.

<!-- mcp-name: io.github.username/azure-devops-mcp -->
```